# Calling `renameSession()` or `tagSession()` more than once

`renameSession()` and `tagSession()`, the TypeScript Agent SDK functions that set a session's title and its tag, can both be called repeatedly on the same session safely. When several titles have been set with `renameSession()`, the most recent one wins. The same rule governs `tagSession()`: whichever tag was applied last is the one in effect.

```typescript
import { renameSession } from "@anthropic-ai/claude-agent-sdk";

// sessionId is the UUID of an existing session
await renameSession(sessionId, "Draft");
await renameSession(sessionId, "Final"); // "Final" wins
```